The Claude Tag API is a beta feature of Claude Platform, and its beta header is `experimental-claude-tag-2026-10-21`. Only Claude Enterprise organizations have access to it. Among its uses is managing the credentials in a Claude Tag Bundle, which Claude draws on to call outside services from Slack: the API can add, read, update and delete them.